**Where does the monthly retraining job go?**

A subtitling studio has been running its own language model and retraining it each month on approved captions. While moving the product to the Claude API, an engineer looks for the place to port that job.

The job is fine-tuning: training a pretrained language model further on additional data. The Claude API does not currently offer it, so the monthly script has no counterpart there. A team that wants to explore fine-tuning should raise the question with its Anthropic contact.

The starting point also differs from what the engineer may expect. Claude is not a bare language model waiting to be shaped into an assistant, since it has already been fine-tuned to be a helpful one. The migration plan can therefore drop the retraining step from the API work and list a conversation with Anthropic as a separate item.